**I've written some new functionality for the Computer Use Demo. Where should my tests live, and how do I run them?**

Put them in the `tests/` directory. The contributing guidelines for the Computer Use Demo in Anthropic's anthropics/claude-quickstarts repository ask you to follow the existing test patterns, and `tests/tools/` has examples to model yours on. Use pytest fixtures where they are appropriate. One command runs the tests:

```bash
pytest
```

There is one firm condition to keep in mind: tests must pass in async mode. That mode is configured in `pyproject.toml`, the same file that holds the Pyright type-checking configuration.